**Q: I thought `ANTHROPIC_API_KEY` was the only way to give Claude Code a key. Our LLM gateway wants a bearer token, so what do I do?**

Use `ANTHROPIC_AUTH_TOKEN`. Claude Code has three ways to authenticate requests to an LLM gateway:

- `ANTHROPIC_AUTH_TOKEN` holds a static key that is sent as `Authorization: Bearer`.
- `ANTHROPIC_API_KEY` holds a static key that is sent as `x-api-key`.
- `apiKeyHelper` is a setting that runs a command to fetch the key.

Between the two variables, pick the one that matches the header your gateway reads. A rollout needs one of the three options, unless developers sign in with their company accounts.